An old setting of 100,000 carries over unchanged, while one of 20,000 must become 50,000. These are 0.x `context_token_threshold` figures being ported to server-side compaction, a beta feature, on the `anthropic` Python SDK 1.x tool runner, where the Claude API accepts no trigger under 50,000. For the 20,000 case, the raised number goes into the `trigger` of a `compact_20260112` edit under `context_management`:

```python
runner = client.beta.messages.tool_runner(
    ...,
    betas=["compact-2026-01-12"],
    context_management={"edits": [{"type": "compact_20260112", "trigger": {"type": "input_tokens", "value": 50_000}}]},
)
```